**Decision guide: does Music Generator fit your request?**

These questions help you decide whether Music Generator, a chord arranger plugin in the Claude marketplace, matches what you want to make.

**Do you have the notes?**
If you can supply explicit MIDI notes, the plugin has what it works from. According to its marketplace listing, arranging the notes you provide is its function. If all you have is a verbal description of a piece, the fit is poor, because Music Generator operates without a text-to-music model, the kind of model that creates music from written prompts.

**Do you want an instrumental result?**
What the plugin produces is an instrumental audio file, made with the chosen instrument. One of its two included components, midi-arrangement-megascenes, states its trigger in the same terms: "Use when the person wants an instrumental arrangement of supplied MIDI notes".

**Is MegaScenes where you want the file kept?**
The audio is saved in your MegaScenes library. The plugin's other component, Music Generator Megascenes, is the part that connects to megascenes.com.

**Is a link the delivery you expect?**
Under midi-arrangement-megascenes, Claude is told to do two things: create the finished file with MegaScenes, and give you its file link.

Four yes answers describe the case that the listing covers. You bring MIDI notes, an instrument is chosen, the arrangement is created with MegaScenes and stored in your library there, and you receive a link to the file.